The Claude Financial Data Analyst quickstart, published in Anthropic's claude-quickstarts repository, lists three items in its backend stack. They are Next.js API Routes, the Edge Runtime, and the Anthropic TypeScript SDK. The SDK appears under its package name `@anthropic-ai/sdk`, at version v1.x. The app as a whole is a Next.js project for analyzing financial data via chat.